A hotel group runs its systems on Microsoft's cloud, while a chain it recently acquired uses AWS. The developer wants Claude to operate a front desk program by mouse and keyboard in both places and wonders whether either cloud rules that out.

Neither does. The computer use tool, which gives Claude screenshots and desktop control, is listed as stable on:

- the Claude API
- Amazon Bedrock, including `bedrock-runtime`
- Claude Platform on AWS
- Claude Models on Google Cloud, both Anthropic managed and Google managed
- Microsoft Foundry

The group can use Microsoft Foundry for one chain and Amazon Bedrock or Claude Platform on AWS for the other. Tool versions still need checking per model: Claude Sonnet 4.6, for instance, supports computer use only through `computer_20251124`, which requires a beta header. On every platform, the hotel group's own application executes the actions that Claude requests.